Your main Claude Code conversation can keep moving while other work proceeds, because Claude is able to hand tasks off and, by default, runs them in the background. The workers that receive these tasks are called subagents. Wide searches across a codebase can go to Explore, a built-in agent, and side tasks can be forked as long as fork mode stays on (it is on by default). Delegation is Claude's decision, so when it handles something directly that you wanted delegated, request a subagent explicitly in the prompt.